`--debug` is one of the global flags of the `ant` CLI for the Claude API, and it can be written directly after `ant`, ahead of the resource and the action. Commands in this CLI follow a `resource action` pattern. In the example below, the resource is `beta:agents`, a beta resource, and the action is `list`.

```bash
ant --debug beta:agents list
```

With the flag in that position, the command prints its HTTP request and response to stderr.